EFS coverage, that is, what the beta Enterprise Frontier Safeguards applies to on Claude Models on Google Cloud (Anthropic managed), is all-or-nothing within a workspace. Once EFS is on there, every request to every model falls under it, and you can't narrow it to particular models or calls. Partial coverage comes from separate workspaces: send the traffic that should use EFS to its own workspace. The Default Workspace isn't an option for that role, since it can't use EFS.